**How to write paths in a Claude Code plugin manifest**

Begin each path in a Claude Code plugin's manifest (`plugin.json`) with `./`, and write it relative to the plugin root, the directory that contains `.claude-plugin/plugin.json`. The path has to stay inside that root once resolved. If it lands outside, Claude Code drops it and reports the problem with the message `<component> path escapes plugin directory`.